Industry association member directories are usually the single best place to find leads by web research, according to lead-finder, a skill in Anthropic's Small Business plugin. For searches done without Apollo, the skill also sends Claude to business registries and license lookups at the state and county level, to chamber of commerce member lists, and to LinkedIn company search. Review platforms are included when filtered by category and geography, and local news is read for expansions, openings, and awards.